**What should `messages` contain when I restart a thread so only the compaction summary goes forward?**

A single `assistant` message whose only content is the compaction block. This applies to compaction at a token threshold (`compact_20260112`) with message threads, a beta feature, on the Claude API, Claude Platform on AWS, and Claude in Microsoft Foundry.

Before you do it, confirm that the block's `content` is not `null`. Then take the Claude SDK thread helper's fields from `thread.params`, replace `messages` with that one message, and start a new thread. The helper won't do this step itself.

Also look at `stop_reason`. When it is `"refusal"`, the helper has taken back the messages you gave to that call, so put them in your next request.